**Why the service role comes first among Claude in Amazon Bedrock's authentication paths**

Security in Claude in Amazon Bedrock has a part that the service fixes and a part that the customer chooses. The fixed part is the infrastructure. AWS manages it, and Anthropic staff have no access to the systems that run inference, an arrangement called zero operator access. This lets a developer keep a sensitive application inside the AWS security boundary from end to end while still writing requests in the Messages API shape that the Claude API uses.

The chosen part is authentication, and there are three paths to match against security requirements.

The recommended one is a *Bedrock service role* with AWS-managed keys, which gives the most secure form of long-lived access. Setting it up takes two parties. An AWS administrator provisions the role and gives developers `iam:PassRole` on its ARN. When a developer then calls the API, Bedrock assumes the role on that developer's behalf.

*IAM assumed roles* suit identity-federated access, where people sign in through a corporate identity provider. A session on this path lasts 12 hours at the most.

*Bearer tokens* come last. A bearer token, which AWS names an Amazon Bedrock API key, lets a caller reach the endpoint without signing requests with AWS credentials. The low ranking follows from AWS's guidance to sign with temporary credentials whenever possible. The token remains the right tool in one situation: software that is unable to sign its requests.